**Short chats pass, long chats fail: an Inference hooks symptom**

When an AI security server for Claude Enterprise Inference hooks returns verdicts for brief conversations but produces webhook failures on long ones with large attachments, a body size default is one possible cause. Anthropic sends the whole transcript, up to a protocol maximum of 64 MiB, and treats a refused body as a webhook failure. Two common settings are much smaller out of the box: the Express parser `express.json()` stops at 100 kB, and the nginx directive `client_max_body_size` stops at 1 MB.